**True or false: five claims about running your own workers for self-hosted Claude Managed Agents**

Workers are the processes that run an agent's tools. In production on a self-hosted server, each session gets its own container, built from a sandbox image.

**1. "Any SDK worker honors a policy that denies a tool call."**
False. A worker built on the latest SDK version never runs a denied call, and it holds a call that needs approval until the approval comes. Workers on earlier versions run each call the moment it arrives.

**2. "The environment key is safe in a session's container, since it belongs to the same environment."**
False. The server accepts `ANTHROPIC_ENVIRONMENT_KEY` for all sessions in the environment. The container gets the work item's secret instead, valid for one session. It goes in a file readable only by the container's user, with the path in `ANTHROPIC_WORK_SECRET_FILE`.

**3. "`nc` is required only on Kubernetes."**
True. The sandbox's startup checks there use it, and it must support `-z`, `-w`, and IPv6. All custom images need `curl`, `jq`, Git 2.38 or later, and ripgrep, which the worker's `grep` tool relies on.

**4. "`RUN test -r /etc/terminfo/d/dumb` can be copied unchanged to any base image."**
False. That path suits Alpine with `bash` installed. Debian or Ubuntu keeps `d/dumb`, the terminal description that the worker's `bash` reads, under `/lib/terminfo` or `/usr/share/terminfo`. Use whichever directory holds it, both in `TERMINFO` and in the test, which fails the build when the file is absent.

**5. "A script in the image points a session's tools at the server's egress gateway."**
True, when the server runs a gateway. The script is `cma-with-egress`, and it runs ahead of the worker, either as a prefix to the worker's command or through the release archive's `kubernetes/sandbox/worker.sh`.